The ap-processor skill in Anthropic's small-business plugin names six exception types, the kinds of problem that can surface when a vendor bill is checked against the purchase order (PO) and the receiving record. They are price above PO, billed more than received, received but never billed, billed but never received, duplicate, and unreadable field. The skill pairs each type with an example of how Claude should word it.